**The SDK never attempts the login**

Staging works, but in production a parking app's receipt-parsing worker stops with a message about missing credentials. No token request is even sent. The production manifest sets the rule ID and the token path, and the organization line was lost in a merge.

To perform a Workload Identity Federation exchange (an identity provider's JWT traded for a short-lived Claude API token) from the environment, the Anthropic SDK needs three values. If any one is unset and no profile is active, it reports missing credentials instead of exchanging.

```bash
export ANTHROPIC_FEDERATION_RULE_ID=fdrl_...
export ANTHROPIC_ORGANIZATION_ID="<organization UUID>"
export ANTHROPIC_IDENTITY_TOKEN_FILE=/var/run/secrets/anthropic.com/token
```

The third value can instead be `ANTHROPIC_IDENTITY_TOKEN`, which holds the literal JWT. Restoring the organization variable completes the set. Configuring a profile is the other way to resolve the error.